**Q: How long does Claude Desktop on 3P keep the headers my helper script returns, and when does it fetch new ones?**

Two keys on the `managedMcpServers` entry control this for the headers helper, the executable set in `headersHelper`. `headersHelperTtlSec` is the number of seconds the returned headers stay valid, and it defaults to 300. `headersHelperRefreshBufferSec` is how many seconds ahead of expiry the helper runs again, with a default of 60. Give the buffer a value larger than the time your helper typically takes to run.

```json
{
  "name": "ticketing",
  "transport": "http",
  "url": "https://tickets.example.corp/mcp",
  "headersHelper": "/opt/corp/bin/corp-sso-token",
  "headersHelperTtlSec": 900
}
```

Here the headers last 900 seconds, and the helper re-runs 60 seconds before they expire.